**Q: Zoom Apps SDK: does `authorize()` initialize the SDK?**

No. According to the zoom-apps-sdk skill in the partner-built Zoom plugin for Claude, the two methods of `@zoom/appssdk` do different jobs. `config()` initializes the SDK and requests capabilities, the named APIs your app will use, and it must be called before any other SDK method. `authorize()` triggers In-Client OAuth, which authorizes the user inside the Zoom client with no browser redirect.

```javascript
import zoomSdk from '@zoom/appssdk';

await zoomSdk.config({
  capabilities: ['authorize', 'onAuthorized'],
  version: '0.16'
});

const { codeChallenge, state } = await fetch('/api/auth/challenge').then(r => r.json());
await zoomSdk.authorize({ codeChallenge, state });
```

Here the code challenge and state come from your own backend, and the result arrives through the `onAuthorized` event.